**Environments Work endpoints for a custom worker on Google Cloud**

The Environments Work endpoints are what a self-hosted Claude Managed Agents (beta) worker calls directly on Claude Models on Google Cloud (Anthropic managed). `self_hosted` environments are supported on that platform, but only with a worker that you write yourself. None of the pre-built workers supports it: that rules out `ant beta:worker` along with the Python, TypeScript and Go SDK helpers. The endpoint reference is at `https://platform.claude.com/docs/en/api/beta/environments/work.md`.